**Q: With thinking off, I've hit two separate 400s on the Claude API: one for asking for `max` effort, one for changing effort between turns. Do they need separate fixes?**

They share the same two fixes. Both errors occur on Claude models that limit effort when thinking is turned off with `"disabled"` or `"between_tools"`.

- If thinking must stay off, choose a single `output_config.effort` level, `high` or below, and keep it.
- If you need `xhigh` or `max`, or want to vary effort from turn to turn, omit the `thinking` field or request adaptive thinking:

```json
{ "thinking": { "type": "adaptive" }, "output_config": { "effort": "max" } }
```

Although the error messages say to "enable thinking", don't send `thinking: {"type": "enabled"}`. These models reject that value.